Smarter Drafter is a plugin listed in the Claude marketplace on claude.com. Its listing describes it in one line: "Draft client-ready legal documents from your firm's approved templates, inside Claude." The templates belong to the user's own firm, and the drafting takes place in a Claude conversation. The plugin works through the Smarter Drafter MCP, which connects Claude to the firm's document automation engine.